**Our codebase mixes C#, PHP and Python, and I need to grep for every place we seed a Claude Managed Agents session. Which spellings should I search?**

Three of them. The field that sends events to a session at creation in Claude Managed Agents (beta) follows each SDK's naming:

| SDK | Field name |
| --- | --- |
| Python | `initial_events` |
| Java, PHP | `initialEvents` |
| C#, Go | `InitialEvents` |

A case-insensitive search for `initialevents` would catch the PHP and C# forms but miss Python's underscore, so search for that one separately. If you also look for where the agent is passed to the session, note that C# and Go capitalize that field as `Agent` instead of `agent`. Under any spelling, it is the same optional array of up to 50 events.